**Q: I already finished "AI Fluency: Framework & Foundations." Isn't the pK–12 educator course the same material under a new title?**

No, it is an adaptation. The Claude Academy course "AI Fluency for pK–12 educators" builds on Anthropic's "AI Fluency: Framework & Foundations" and reworks it specifically for the pK–12 educator context. In that setting, limited resources, accountability to multiple stakeholders and mission-driven work create unique considerations for AI collaboration. The educator course touches the foundational concepts only lightly and applies the 4D Framework (Delegation, Description, Discernment, Diligence) to common tasks in education, such as creating differentiated instructional materials and protecting student data.